**Q: I came across something called Zapier for Sales while browsing Claude plugins. My team uses Close. Is it only for Salesforce shops?**

No, Close is one of the systems it names. Zapier for Sales is a plugin listed on the Claude marketplace, and its listing says it works leads and deals in seven systems: Follow Up Boss, Pipedrive, Salesforce, HubSpot, Close, Zoho CRM and LeadConnector. The plugin does this work through Zapier. Salesforce is one entry on that list, alongside Close and the other five, so a team that keeps its leads and deals in Close falls within what the Zapier for Sales listing describes.